**In Python, I'd like to count or handle tool failures my own way rather than letting them flow silently back to Claude. Is there a hook?**

Use `runner.generate_tool_call_response()`. By default, the Python SDK's tool runner (beta) passes tool errors back to Claude. Calling this method inside the loop, on turns where `message.stop_reason == "tool_use"`, gives you the tool results before the runner sends them. It returns a dict shaped like `{"role": "user", "content": [...]}`, and `block.get("is_error")` identifies the failed blocks:

```python
for message in runner:
    tool_response = None
    if message.stop_reason == "tool_use":
        tool_response = runner.generate_tool_call_response()

    if tool_response is not None:
        for block in tool_response["content"]:
            if block.get("is_error"):
                logger.error(f"Tool error: {json.dumps(block['content'])}")
```

This version logs and continues, which lets Claude handle the error. To stop the loop instead, raise an exception such as `RuntimeError` at that point.